**Troubleshooting: List Skill Versions in the Claude API**

These entries cover `GET /v1/skills/{skill_id}/versions`, the Claude API endpoint that returns the versions of one skill.

**Symptom: only 20 versions come back, although the skill has more.**
Twenty is the default page size, used when the `limit` query parameter is omitted. One remedy is to raise `limit`, which accepts values up to 1000. The other is to check `next_page` in the response body. A string there is a token for more results, and sending it as the `page` query parameter fetches the following page. You have seen everything only when `next_page` is `null`.

**Symptom: you are unsure whether a `limit` value is valid.**
The permitted range runs from a minimum of 1 to a maximum of 1000. Values such as 0 or 5000 fall outside it. A skill with more versions than one page holds has to be read through `page` tokens.

**Symptom: the request fails with HTTP status 400.**
Look inside the response body at `error.details.error_code`. The endpoint has two specific codes, and both use status 400:

- `claude_code_key_creator_not_member`
- `organization_on_hold`

Because the status is identical, it cannot tell you which of the two occurred, and only the code distinguishes them.

**Symptom: the failure matches neither code.**
Any method in the Claude API can also return the general HTTP errors, so a failure on this endpoint isn't limited to the two codes above.